**When a speedup touches the model's input or output**

Consider an engineer who shortens a prompt, reworks an agent's loop or gets the model to write fewer tokens in order to speed up a Claude API application. After any of these edits, the model is reading or producing something different from before, so a faster timing alone does not show that the edit is acceptable. The results must be compared on an eval. Latency work classifies these three edits, to input tokens, the agent loop and output tokens, as loop and output changes.